**My lead asked me to write up how we handle a recurring ops task, and I've never done one. She called it a runbook. What does Anthropic's Engineering plugin say should be in it?**

A runbook is an operational document built around a procedure, and the `documentation` skill in Anthropic's Engineering plugin (anthropics/knowledge-work-plugins) gives it five parts. Its list begins with when to use this runbook, followed by the prerequisites and access needed. The step-by-step procedure comes third. Rollback steps are the fourth part, and an escalation path is the fifth. Saying "write a runbook" is also one of the phrases that triggers the skill.